**Q: Got the "unexpected capacity constraints" message, so Claude is down, right? I was about to tell my team there's an outage.**

Hold off on that, because a capacity constraint is not an outage. When Claude shows "Due to unexpected capacity constraints, Claude is unable to respond to your message. Please try again soon," the system is functioning normally and is managing high demand across all users. The condition is temporary and typically clears as demand patterns shift through the day. The recommended response is to try again in a few minutes. Real service incidents, where Claude is unavailable or significantly degraded for all or most users, are posted at status.claude.com.